**Design note: operating Claude Code on managed hosts and self-hosted runners**

This note records what Claude Code 2.1.337 (December 4, 2026) changed for platform teams.

*Idle capacity.* On a self-hosted runner, a session can be re-opened with nothing to run. The release made the runner release such a session at `--release-idle-session-min` if that is sooner. A metric named `ready_idle_sessions` counts these sessions, which makes it the number to watch for them.

*What the runner reports.* Self-hosted runners were changed to tell Anthropic's service about three host conditions: the host asks for another model provider, it defaults to plan or accept edits mode, or it bans auto mode in managed settings.

*Auto mode diagnostics.* Auto mode depends on a safety check, and that check can be refused or blocked. For gateways, cloud providers and self-hosted runners, 2.1.337 had Claude or the session's error report the problem and name who can fix it.

*Long MCP sessions.* Deployments on third-party providers, or with telemetry or feature flags turned off, gained better MCP tool calls after compaction. Claude could tell which tools it had loaded and could load them again.

*Settings kept at sign-in.* Signing in to an Enterprise Admin Console organization was changed to keep parts of the computer's configuration:

| Computer's configuration | Result after sign-in |
|---|---|
| Managed allow rules | Kept |
| Default mode | Kept |
| Status line | Kept unless the console has its own |
| MCP server list | Kept unless the console has its own |